A developer building a warehouse-inventory agent on Claude Fable 5.2 wants to tell the model, right after a stock lookup returns, to show quantities in cases for this reply only. Her workaround injects the note and strips it on the next request. Since then the model has been losing its earlier reasoning.

Claude Fable 5.2 has preserved thinking: each `thinking` block's signature records the conversation before it, so removing the note is an edit that invalidates later blocks. The Claude API has a turn-scoped system message for one-turn reminders. She appends it after the `tool_result` message it applies to and enables the beta `mid-conversation-system-clear-at-2026-08-21`, which the feature requires.

```json
{"role": "system", "clear_at": "next_user_message", "content": "Show quantities in cases for this reply."}
```

The next user message clears it. The message stays in the stored history and is replayed unchanged, so nothing has to be stripped.